`navigate`, a member of the Anthropic TypeScript SDK's beta browser toolset (`browser_toolset_20260801`), receives `input.url` exactly as the model wrote it, or one of the words `back`, `forward` or `reload`. The driver should read the address the same way as its `urlPolicy`, your check on each navigation address. That means adding `https://` when no scheme is present and refusing every other scheme you don't intend to open, for instance `javascript:`, `view-source:`, `data:` and `file:`.

```ts
protected override async navigate(ctx: BetaToolsetCallContext, input: Beta.BetaBrowserNavigateInput) {
  const page = await this.backend.goto(input.url, input.tab_id); // input.url: as the model wrote it
  return { url: page.url, status: page.status, title: page.title };
}
```